A retired engineer working through olympiad problems for pleasure meets one that asks for a family of matrices with control over which pairs give the same product in either order. She knows how to produce generic vectors, but the problem wants matrices.

The construction patterns of the math-olympiad skill (`known_constructions.md` in the GitHub repository anthropics/claude-plugins-official) bridge that gap in a note called "Rank-1 from vectors". It suggests rank-1 idempotents, matrices of rank one that equal their own square:

```
A_i = v_i w_i^T
```

Each such matrix is the projection onto `span(v_i)` along a complementary hyperplane. According to the note, this form turns vector genericity into commutator conditions: `[A_i, A_j] = 0`, which says that the two matrices commute, holds if and only if a specific determinant vanishes. The note follows the skill's moment curve pattern, where the vectors `(1, t, t², ..., t^{k-1})` at distinct t give the genericity.